A sourcing specialist is looking for a second vendor for a component whose technical data carries export restrictions. He assumes Claude can put the quote package together now, and that the restriction only matters once someone is about to press send.

The `supplier-escape-to-alternate-source` skill in the Claude for Manufacturing plugin places the check earlier than that. It treats ITAR or export-controlled data as a "blocking gate before assembly, not before sending." The gate therefore comes before the request for quote (RFQ) package for an alternate source is put together in step 4 of the chain, which runs through `supplier-quote-request`. This is separate from the chain's Gate 2, the release approval under which nothing goes outbound to a supplier until a person releases it.